Client-side execution is the reason Claude's computer use tool is eligible for zero data retention (ZDR), with restrictions applying to Covered Models. The developer's application controls where and how the data is stored. Screenshots, mouse actions, keyboard inputs, and any files in a session are captured and stored in that environment, not by Anthropic. Anthropic does process the screenshot images and action requests in real time as part of the API call, and the API and data retention policy governs retention for those requests.